# Briefing: the building blocks of Confluence Query Language

Confluence Query Language (CQL) is the query syntax of Confluence Cloud's v1 search endpoints. The confluence plugin in Anthropic's claude-tag-plugins repository documents it as fields, operators and functions.

**Fields.** The `type` field takes `page`, `blogpost`, `comment`, `attachment`, `space` or `user`. The other fields are `id`, `title`, `text` (full-text), `space`, `space.key`, `space.title`, `space.type`, `label`, `creator`, `contributor`, `mention`, `watcher`, `favourite`, `parent`, `ancestor`, `container`, `created`, `lastmodified`, `content` and `macro`. On attachments and comments, `content` holds the ID of the containing content, and `macro` finds pages that use a macro.

**Operators.** Comparisons use `=`, `!=`, `~` (contains or fuzzy), `!~`, `>`, `>=`, `<`, `<=`, `IN` and `NOT IN`. Logic comes from `AND`, `OR`, `NOT` and parentheses. Sorting is written `ORDER BY <field> [ASC|DESC]`.

**Functions.** Time functions include `now()`, relative forms like `now("-7d")`, `startOfDay()`, `startOfWeek()`, `startOfMonth()`, `startOfYear()` and `endOfDay()`. The others are `currentUser()`, `currentContent()`, `currentSpace()`, `favouriteSpaces()`, `recentlyViewedContent(limit, offset)` and `recentlyViewedSpaces(limit)`.

**Sample queries.**

```
type = page AND space = ENG AND label = "howto"
type = page AND title ~ "onboard*" ORDER BY lastmodified DESC
contributor = currentUser() AND lastmodified >= now("-30d")
ancestor = 12345
type = attachment AND container = 12345
```

The first line filters pages by space key and label. The second sorts title matches by modification date, descending, and the third combines two functions. The fourth returns all descendants of page 12345, and the last returns the attachments on that page.